**Which region goes in the hostname when I pull Access Transparency events on Claude Platform on AWS, and may I write the filter as `activity_types[]`?**

Use the region of one of your workspaces for `{region}`. Don't write bare brackets: keep them encoded as `%5B%5D`, or the signature won't match. The request goes over HTTPS and is signed with your AWS credentials:

```http
GET https://aws-external-anthropic.{region}.api.aws/v1/compliance/activities?activity_types%5B%5D=anthropic_access
anthropic-version: 2023-06-01
```

This reads your Compliance API Activity Feed. The filter is optional, and including it limits the results to `anthropic_access` events, the Access Transparency records of someone at Anthropic viewing your data. The IAM principal that signs the request needs the `aws-external-anthropic:ListComplianceActivities` action.